`fast-mode-2026-02-01` is the beta that a Messages API request includes to use fast mode on Claude Opus 5. For that model, fast mode has research preview status on the first-party Claude API, and it is priced at $10 / $50. These terms are specific to Claude Opus 5: on Claude Opus 5.5, fast mode needs no beta flag and is priced at $8 / $40.